Cutting off a Claude plugin's access to an outside service doesn't require removing the plugin. Each bundled connector, the component that reaches the service with the account you connected, can be disconnected while the plugin remains installed. Open the plugin from your plugins list at claude.ai/customize/plugins/yours, look under **Connectors** on its page, and disconnect the one you no longer want. Skills that depend on that service lose access to it until the connector is connected again.